A small firm has stopped taking employment disputes, and its managing attorney asks the litigation-legal plugin to strip that kind of matter out of the firm's settings altogether.

The `/litigation-legal:customize` skill in Anthropic's claude-for-legal repository has a guardrail for this: "Never delete a section." When a user wants to "remove" a matter type from scope, the skill tells Claude to offer marking it with this label instead:

```
[Not currently handled]
```

Claude is also told to explain what changes in intake routing, meaning how new matters get directed when they come in. The managing attorney therefore runs `/litigation-legal:customize`, describes the matter type the firm no longer takes, reviews the routing explanation and confirms. The section stays in the practice profile with the label applied.